**`read_reason` and `actor` in a Get Review Item response**

`read_reason` states why an item is readable, and `actor` states who a message is attributed to. The sample response of Get Review Item, in the Claude API's beta Compliance API, shows:

```json
"actor": {
  "email_address": "email_address",
  "type": "user_actor",
  "user_id": "user_id"
},
"read_reason": {
  "type": "safeguards_review"
}
```

`safeguards_review` means Anthropic flagged the item for your organization to review. A `user_actor` is a user, and `email_address` is set only for a current member of an organization that the API key can read. Both fields can gain new types.